Dev owns a board game shop that sells through online retailers, and he wants help setting up ads for a new title. His worry is that an AI assistant might launch something or raise a budget before he has looked at it.

The marketplace listing for the Adspirer Retail Ads plugin for Claude speaks to both points. It says the plugin, which runs Amazon Ads and Walmart Connect retail media through Adspirer's hosted Retail Ads MCP (Model Context Protocol) server, can create and optimize Sponsored Products campaigns, keywords, bids and budgets. Sponsored Products is the campaign type that the listing names.

Two controls come with that ability: "New campaigns are created paused, and every spend change needs your approval." A campaign built for Dev's new game would therefore start in a paused state, and any change to spend would wait for his approval.